Teams that build their own sandbox image for self-hosted Claude Managed Agents have one extra thing to handle when they turn on the egress gateway, the `cma-egress` proxy that carries sandbox traffic to the internet and fills in real secret values. In that custom image, the worker needs to be started through `cma-with-egress`.